**A teammate asked me to approve her PR this afternoon. What's the quick way to have Claude Code look it over first?**

Run `/code-review` and pass it the PR number. That reviews your teammate's pull request so you can see the feedback before approving. The same command is the one to use for fast feedback on your own changes as you work.

`/code-review` runs locally in your Claude Code session, takes seconds to a few minutes, and counts toward normal usage. The heavier alternative is `/code-review ultra`, a research-preview cloud review meant for substantial changes before merge. It takes roughly 5 to 15 minutes and costs about $5 to $25 per review after any free runs.